The maintainer of a board-game rules assistant for iPhone wants to try a Claude model whose ID she knows, but her installed Swift package has no matching name for it. She considers forking the repository to add one.

With Claude for Foundation Models (beta), no fork is needed. New models arrive as new `ClaudeModel` constants in package releases, and `ClaudeModel` in Xcode shows the current list. When an ID isn't compiled in, she constructs the value herself and declares what the model accepts:

```swift
let model = ClaudeModel(
  id: "claude-experimental-x",
  capabilities: .init(samplingParams: false, effortLevels: [.low, .high])
)
ClaudeLanguageModel(name: model, auth: auth)
```

Here `auth` is her credential, and she substitutes her model's ID and capabilities. No shorthand guesses them, and they must be right, because sending a field that a model rejects is a hard error.